**`workflow_run.status_idle` and its counterpart in an event listing**

`workflow_run.status_idle` and `workflow_run.status_running` distinguish idle from running among the open dynamic workflow runs of a Claude Managed Agents (beta) session. A client adds both to `types[]` when listing the session's events and reads each open run's newest status event, once the run has one. The running value deserves caution on two counts. It does not prove that any thread is at work, and a run paused after an interrupt might still show as running.